**Why vendor versus customer is asked first**

Liability caps, indemnity direction, termination rights and IP ownership all change depending on whether a team is the vendor or the customer, as does nearly every other playbook position. A vendor sells its own product or service and usually works from its own paper; a customer buys from vendors and usually works from theirs. For that reason, setup in Anthropic's claude-for-legal Commercial Counsel plugin asks early on whether to build a sales-side playbook, a purchasing-side playbook, or both.